A logistics coordinator named Tomás has heard from a colleague that Claude can draft leadership updates through a slash command. He works in a desktop app most days and in a terminal occasionally, and he wants to know where the command runs and how to get it.

The command is `/status-report`, and it comes in the Operations plugin. That plugin is designed primarily for Cowork, Anthropic's agentic desktop application, and it also works in Claude Code. Installation takes two commands, run in order. The first adds Anthropic's anthropics/knowledge-work-plugins repository as a plugin marketplace, and the second installs the Operations plugin from it:

```bash
claude plugin marketplace add anthropics/knowledge-work-plugins
claude plugin install operations@knowledge-work-plugins
```

With the plugin installed, Tomás can invoke `/status-report` to generate a report with project updates, KPIs, risks and action items.